**Code review: a CI step that runs Claude Code on Alpine Linux**

The proposed step is one line:

```sh
claude -p "summarize why the tests failed"
```

*The flag.* This is the right choice. With `-p`, Claude Code, Anthropic's coding agent, works non-interactively: it takes the prompt, runs a single time and prints the result. That shape fits CI hooks, pre-commit checks and piping into other tools.

*Authentication.* A `-p` run can use either a logged-in session or `ANTHROPIC_API_KEY`. For CI, API-key auth is the preferred option, so provide the key to the job.

*MCP servers.* MCP connects Claude Code to external tools such as an issue tracker. A server that needs OAuth has no way to prompt during a non-interactive run, so prefer servers configured with tokens in environment variables. Approvals you granted interactively do not carry over to `-p` mode either.

*Search.* Claude Code bundles ripgrep, so it normally needs no installation. This image is Alpine, though, and the bundled binary can fail on Alpine/musl systems. If Claude can't find files or searches come back empty, install the system copy and tell Claude to use it:

```sh
apk add ripgrep
export USE_BUILTIN_RIPGREP=0
claude -p "summarize why the tests failed"
```

*Shared setup.* The repository's `.claude/` directory is untracked. Check it in (CLAUDE.md, commands, MCP config) so that anyone who clones the repo gets the same setup automatically. If other teams want your skills, the reusable prompts invoked as slash commands, package them as a plugin that those teams install via `/plugin`.